# Code review: a `managedMcpServers` entry for Claude Desktop on 3P

A pull request adds a managed MCP server, a connector that the organization deploys to users' devices, to the `managedMcpServers` key delivered by MDM. The server redirects requests for `/mcp` to its final address, `/mcp/`.

```json
[
  {
    "name": "wiki",
    "type": "http",
    "url": "https://wiki.example.corp/mcp",
    "oauth": true
  }
]
```

**Comment 1, blocking: the entry has no `transport`.** Every entry other than a built-in server needs that field, and `wiki` isn't a built-in server. When a managed server is missing and the app reports a configuration error, an absent `transport` is the thing to check.

**Comment 2: `type` does nothing here.** This line looks copied from a plugin's `.mcp.json` file, where `type` is the field name in use. Claude Desktop doesn't read `type` in a managed entry, so it can't stand in for `transport`. Rename the field.

**Comment 3: `url` isn't the final address.** The value points to an address that redirects. When the connection test reports that redirects are not followed, the remedy is to put the server's final address in `url`, trailing slash included. For this server, that is `https://wiki.example.corp/mcp/`.

Suggested revision:

```json
[
  {
    "name": "wiki",
    "transport": "http",
    "url": "https://wiki.example.corp/mcp/",
    "oauth": true
  }
]
```

After the change, run the connection test on the entry before deploying it to devices.